**Which workspace do customer-token requests land in?**

*Curious newcomer. When my product calls Claude with a customer's access token, where does it run? We're reorganizing workspaces, and I'd like to archive the old ones first to tidy up.*

With Linked billing (beta on the Claude API), customers pay for your product's Claude usage through their own Claude organization. Requests made with a customer's own access token run in one workspace of your organization: the app's default workspace.

Leave that one out of your early cleanup. Archiving a workspace revokes its customers' OAuth tokens, and it can't be undone. In the six-step move to another default workspace, archiving the earlier one is the sixth and last step, and you do it only if you no longer need that workspace.